# Choosing between organization-wide and user-filtered chat lists

The List chats endpoint of the Compliance API (`GET /v1/compliance/apps/chats`, for Claude Enterprise organizations) has two forms. The presence of `user_ids[]` decides which one applies.

| | Organization-wide | User-filtered |
|---|---|---|
| `user_ids[]` | Omitted | 1–10 values |
| Prerequisite | None | IDs from List organization users |
| Sort | `created_at` (default) or `updated_at` | Always `created_at` |
| `after_id` | Supported | Supported |
| `before_id` | Not supported | Supported |
| `project_ids[]` | Not available | Available |

**You want a full export that stays current.** Use the organization-wide form with `order_by=updated_at`. It is the recommended approach: one loop finds new chats, chats that gained messages, and chats deleted in claude.ai, and no users need to be enumerated beforehand.

**You want the chats of a few named people in creation order.** A legal hold on named custodians (the people whose chats are held) is the typical case. Pass their IDs as `user_ids[]`, with a `created_at.*` bound if you need one. Adding `order_by=updated_at` to such a query returns a 400 error.

**You want to filter by project or page backward.** Only the user-filtered form accepts `project_ids[]` and `before_id`, so either need means supplying user IDs.

**You want to follow named people by update time.** Avoid pairing `user_ids[]` with an `updated_at.*` bound. That combination is deprecated, and after September 22, 2026 it is rejected with a 400 error. Run the organization-wide `order_by=updated_at` walk and pick the custodians' chats out of the results. The user-filtered listing remains the tool for exports ordered by `created_at`.